**Q: I'm pretty new to Claude Code and a coworker told me to run something called `/auto-mode-setup`. What does it actually do, and what does it look at?**

It's a guided setup that teaches Claude Code's auto mode about your environment. The command works in two steps. First it reads two things: your project, and your recent sessions in that project. Then it drafts `autoMode.environment` entries, the settings that tell the auto mode classifier which repos, buckets, and domains you trust.

What you get back is a draft for you to accept. If you accept it, Claude Code writes it to `~/.claude/settings.json`. Anthropic's Claude changelog describes the command this way in the entry announcing its support on Amazon Bedrock, Google Cloud, and Microsoft Foundry.